# Worked example: three tickers through the Earnings Reviewer

Suppose a research team has deployed the Earnings Reviewer managed-agent template from Anthropic's `anthropics/financial-services` repository. Its coverage list has three companies, with the made-up tickers AAA, BBB and CCC.

**Starting the sessions.** The template's README advises fanning out across a coverage list from the team's own orchestration layer, with one session per ticker. Three tickers therefore mean three sessions. For the steering events that direct each session, the team consults `steering-examples.json`.

**Reading the call.** In the AAA session, the transcript is handled by `transcript-reader`, the only tier of the template that touches untrusted documents. This worker has two tools, `Read` and `Grep`, and no connectors. It returns length-capped, schema-validated JSON.

**Collecting the files.** The `note-writer` worker produces the note at `./out/note-<ticker>.docx` and the updated model at `./out/model-<ticker>.xlsx`. For AAA, those patterns give:

```
./out/note-AAA.docx
./out/model-AAA.xlsx
```

The BBB and CCC sessions follow the same patterns with their own tickers.

**Handling a changed thesis.** Now assume that CCC's results change the investment thesis and its DCF (discounted cash flow model) needs rebuilding. The template covers this case with a handoff. The Earnings Reviewer emits a `handoff_request` addressed to `model-builder`, and `scripts/orchestrate.py` routes that request as a new steering event. If the earnings of AAA and BBB leave their theses unchanged, the condition for this handoff does not arise in those two sessions.